To let an agent tidy configuration across dozens of infrastructure repositories, a platform engineer began writing helper scripts for searching files and editing YAML. A Claude Managed Agents (beta) cloud sandbox already carries command-line tools for this work.

The agent has `git` for version control, `curl` and `wget` as HTTP clients, and `jq` and `yq` for JSON and YAML. Fast file search comes from `ripgrep` (`rg`). Text work is covered by `sed`, `awk`, `grep`, `vim`, `nano`, `diff` and `patch`. Archives are handled by `tar`, `zip` and `unzip`, builds by `make` and `cmake`, and `tmux` serves as the terminal multiplexer.

One tool comes with a caveat: `docker` has limited availability. A step that depends on containers deserves a check before the engineer relies on it. The list holds for `cloud` environments only.